A restaurant group's hiring coordinator keeps applicants in a spreadsheet where one column holds labels like "talked to" and "maybe", and nobody agrees on what comes after what. She needs a fixed sequence of steps. The `recruiting-pipeline` skill in Anthropic's HR plugin (repository anthropics/knowledge-work-plugins) gives Claude six stages to work with, in this order:

1. Sourced
2. Screen
3. Interview
4. Debrief
5. Offer
6. Accepted

The sequence spans the range that the skill is meant to cover, from sourcing through offer acceptance. It opens with a candidate who has been identified and contacted, and it closes when the offer is accepted. Debrief, the team decision, is its own stage between Interview and Offer. The coordinator can replace her loose labels with these six names and give each applicant one of them.